**Code review: a team runbook for Claude Code's `/ship` on GitLab**

The runbook covers `/ship` and the watch that follows it, meaning Claude's ongoing work on the merge request. The draft:

```shell
# 1. Start a fresh claude session and type /ship on uncommitted work
# 2. If CLAUDE.md is listed under "Not in the commit:", commit it, then:
git push -u origin <branch>
# 3. For any git sign-in message, set up git's store helper
```

**Step 1.** In a session where the change wasn't discussed, Claude may be unable to write a title or commit message, and `/ship` falls back to something like `Update greet.py and 1 more`. Recommend the session where the change was made, or a prior commit of your own on a branch other than the default branch. A fallback title and the description can be edited on the code host.

**Step 2.** State that the file, whether `CLAUDE.md` or another listed file such as a GitHub Actions workflow, is committed on the merge request's branch once it is open. Drop `-u`. `/ship` sets no upstream, and adding one changes git's settings, which ends a running watch. Use `git push origin <branch>`.

**Step 3.** Split this by message, with commands run in a second terminal in the checkout. `Cannot prompt because user interactivity has been disabled` means that a helper already exists, so run `git push --dry-run --no-verify origin HEAD` and sign in. For `terminal prompts disabled` on a host other than GitHub, run `git config credential.helper` first. Set up a helper through `git help credentials` if the output is nothing or `cache`, then run the same dry-run push and sign in. Note that `store` keeps the sign-in unencrypted on disk, and that setting up a helper ends the watch. Restart with `/steward`, repeating any `+botname` or base branch.